**We denied a connector request last month and have changed our minds. I figured I could just call approve to flip it, but I get a 400. What now?**

A denied request can't be flipped that way. While a Connector Request is `denied`, Approve Connector Request (`POST /v1/organizations/connector_requests/{directory_connector_id}/approve`, in the beta Connectors API for Claude Enterprise) returns `400` with error code `connector_request_denied`. Nobody is waiting on a denied request, so enabling the connector would leave the status at `denied`.

There are two ways forward. You can enable the connector in claude.ai's settings. Alternatively, remove any Connector Request Block, which prevents members from asking for the connector, then wait for a member to ask again and approve at that point.